Hundreds of old customer cases need tidying at a software company, and Marco, the support operations manager, is nervous. He wants help with the cleanup and with writing responses, but he also wants to see what will change, and what will be said, before anything goes ahead.

Zendesk MCP Bridge, a plugin in the Claude marketplace for working on Zendesk tickets from Claude, describes three abilities that fit his concern. Users can draft replies and internal notes for approval. They can make controlled ticket updates. They can also preview bulk maintenance before applying it.

For Marco's cleanup, the order is preview first and apply second. For customer replies and notes to colleagues, the text is a draft that awaits approval. The work uses his existing Zendesk account and permissions, and the plugin requires enrollment in the Zendesk Bridge Open EAP.